**Our shells export `ANTHROPIC_BASE_URL` for a company gateway. How do I stop my `ant` admin token from going through it?**

Two steps cover it. First, remove the variable for every Anthropic CLI command that runs on the privileged profile (the one holding a scope like `org:admin`) by prefixing it with `env -u ANTHROPIC_BASE_URL`:

```sh
env -u ANTHROPIC_BASE_URL ant --profile admin models list
```

Second, fix the address stored on the profile itself. A profile that already exists keeps the base URL of its first login, so clearing the environment variable may not be enough. After logging in, set it explicitly:

```sh
ant profile set base_url https://api.anthropic.com --profile admin
```

Together these keep the privileged token from reaching the proxy or gateway named in `ANTHROPIC_BASE_URL`.